**Total beginner here. With Inference hooks, does my service poll Anthropic for new prompts, or does Anthropic call me?**

Anthropic calls you. Inference hooks are a Claude Enterprise feature, and the sequence has three steps:

1. A user submits a prompt on a governed surface.
2. Anthropic makes an HTTPS `POST` to the endpoint your organization configured for its AI security server, the service you or your vendor operate. The conversation transcript is in the request body.
3. Your server evaluates that content and replies with an allow or deny verdict.

The reply has a deadline called the verdict timeout. Your organization configures it, and the default is 5 seconds. If no verdict arrives in time, your failure handling setting decides whether the request is blocked or proceeds without inspection.